The value `2026-10-21` shows up in Anthropic's sample curl request for removing a user from a workspace with the Claude API. It is sent as `anthropic-version: 2026-10-21`. That header, `anthropic-version`, takes a string and is marked optional for Delete Workspace Member, the beta organization endpoint reached at `DELETE /v1/organizations/workspaces/{workspace_id}/members/{user_id}`, so the endpoint accepts it without requiring it.